During a demo rehearsal, a startup founder taps "Join" in her React Native coaching app and the Zoom video call fails at once, before any picture or sound. She needs to know where to look first.

The fast decision tree in the Zoom plugin's Video SDK React Native preflight runbook (anthropics/knowledge-work-plugins repository) covers this symptom: "Join fails immediately -> invalid/expired token or session field mismatch."

That leaves two things to inspect. One is the session JWT token, which the backend generates, with the SDK Key and Secret stored server-side; it may be invalid or expired. The other is the set of session fields, `sessionName`, `userName` and role type, which must be resolved before join and may be mismatched. The runbook's first quick probe confirms the fix: token issuance and join succeed once end-to-end.